**Can a repository switch off or weaken Claude Code's Bash sandbox?**

An organization can keep a repository from flipping several Bash sandboxing switches in Claude Code v2.1.285 or later. Its managed settings must turn on `sandbox.enabled` and also either set `sandbox.allowUnsandboxedCommands` to `false` or set `sandbox.network.allowManagedDomainsOnly` to `true`. With that in place, if a developer's user settings have `enabled` or `failIfUnavailable` at `true`, a repository's `false` for that key does not count. A repository's `true` is likewise disregarded for four loosening keys: `allowLocalBinding`, `allowAllUnixSockets`, `enableWeakerNetworkIsolation` and `enableWeakerNestedSandbox`.